**`BetaManagedAgentsBedrockMemoryActor`**

`BetaManagedAgentsBedrockMemoryActor` is a type in the beta Managed Agents API on Amazon Bedrock. It records who wrote a memory version. It is a union type, meaning that a value takes the shape of one of several member types. The Claude API reference defines it this way:

```
BetaManagedAgentsBedrockMemoryActor = BetaManagedAgentsBedrockSessionActor or BetaManagedAgentsPersonActor or BetaManagedAgentsRoleActor or 2 more
```

That definition names three members, `BetaManagedAgentsBedrockSessionActor`, `BetaManagedAgentsPersonActor` and `BetaManagedAgentsRoleActor`, and counts two further types, for five members in all.